A month-end close in TRES Finance can begin with a single pass/fail view, found on the Summary tab of the Ledger Reconciliation report (API type `RECONCILIATION_LEDGER`). Two conditions change the choice. A user who wants quantity movement alone, with no on-chain comparison, has a simpler option in Asset Roll Forward. A user who must also see how cost basis moved adds Cost Basis Roll Forward. This is the month-end advice of tres-report-advisor, the report-recommending skill in the TRES Finance plugin for Claude Code.